The "Contributing" part of the infrastructure README in riv2025-long-horizon-coding-agent-demo sets out five steps for modifying the AWS CDK infrastructure:

1. Run `npm run build` to compile the TypeScript.
2. Run `cdk diff` to preview changes.
3. Test in the dev environment first.
4. Document new resources and outputs.
5. Update the cost estimates.

Anthropic has archived the repository, which was built for the AWS re:Invent 2025 demo, and issues and pull requests will not be reviewed.